Picture a service whose own logic watches for `stop_reason: "refusal"` in responses from Claude Opus 5.6 and then sends the declined request to an earlier Opus model. Whether that logic picks Claude Opus 4.8, Claude Opus 5, or Claude Opus 5.5, one feature applies to the hand-written retry. It is called fallback credit, and it is in beta.